**How many events can ride along with session creation in Claude Managed Agents, and does the agent begin working right away?**

Up to 50, and yes. The optional `initial_events` field of CreateSession (Managed Agents beta) sends events at creation and starts the agent loop in that same call.

```json
{
  "agent": "agent_abc123",
  "environment_id": "env_abc123",
  "initial_events": [
    { "type": "user.message", "content": [{ "type": "text", "text": "Review the auth module." }] }
  ]
}
```

Validation is all-or-nothing: the list is accepted or rejected as a whole, never in part. Check each entry's type before sending, since only `user.message` and `user.define_outcome` are accepted here. The Python and TypeScript method is `client.beta.sessions.create`.